**Troubleshooting unexpected results in the Spend Limits API (Claude Enterprise)**

These entries apply to Claude Enterprise organizations, the only ones that can use the Spend Limits API.

**An active member shows `period_to_date_spend` of `"0"`.**
The field reports what the member has spent so far in the period. That reading is sometimes temporarily unavailable, and when it is, the API returns `"0"` instead of an error. Handle the value as informational and not as proof that the member spent nothing.

**The cap was raised, yet the member's increase request is still pending.**
This happens when the cap is set with `POST /v1/organizations/spend_limits`. That endpoint writes the per-user override, the limit specific to one member, and does not touch the member's request for a higher limit. Use `POST /v1/organizations/spend_limit_increase_requests/{id}/approve` when a request is waiting, because it resolves the request and writes the override together.

**A member became unlimited after an override was deleted.**
Deleting an override drops the member back to whatever they inherit: a group, seat-tier, or organization default. Where none of those levels has a default, no limit remains. You can write a new override for the member, or configure a default in claude.ai Organization settings. To see what applies now, call `GET /v1/organizations/spend_limits/effective` with a key that has the `read:spend_limits` scope. An `amount` of `null` in the member's row indicates unlimited.